# How to make a workspace member an admin with curl (Claude API)

These steps use the Update Workspace Member endpoint of the Claude API to give a user the `workspace_admin` role in a workspace.

**1. Set three shell variables.** Put the ID of the Workspace in `WORKSPACE_ID`, the ID of the User in `USER_ID`, and your API key in `ANTHROPIC_API_KEY`.

**2. Send the request.**

```bash
curl https://api.anthropic.com/v1/organizations/workspaces/$WORKSPACE_ID/members/$USER_ID \
    -H 'Content-Type: application/json' \
    -H 'anthropic-version: 2026-10-21' \
    -H "Authorization: Bearer $ANTHROPIC_API_KEY" \
    -d '{
          "workspace_role": "workspace_admin"
        }'
```

Three headers go with the call. `Content-Type` declares the JSON body. `Authorization` carries the API key as a bearer token. `anthropic-version` is a string header that this endpoint treats as optional, and here it is set to `2026-10-21`.

**3. Read the result.** The endpoint answers with a `WorkspaceMember` object. A 200 response for this request has the following form:

```json
{
  "type": "workspace_member",
  "user_id": "user_01WxYzAbCdEfGhJkMnPqRsTu",
  "workspace_id": "wrkspc_01AbCdEfGhJkLmNpQrStUvWx",
  "workspace_role": "workspace_admin"
}
```

Check that `workspace_role` shows the role that you asked for, and that the two IDs match the ones you sent.

**4. Adapt the command for another role.** Only the value in the body needs to change. Besides `"workspace_admin"`, the `workspace_role` parameter takes `"workspace_billing"`, `"workspace_developer"`, `"workspace_restricted_developer"` or `"workspace_user"`. To assign the developer role, for instance, send `{"workspace_role": "workspace_developer"}` to the same URL with the same headers.